**Claude Haiku 5.5 vs Claude Haiku 4.5 for agents: any numbers?**

Yes. Anthropic ran an internal set of 79 scripted agent tasks as Claude Managed Agents sessions, five attempts per task. Claude Haiku 5.5, with effort set to `medium`, passed 91% to 93% of attempts across three runs on October 8 and 9, 2026. Claude Haiku 4.5 passed 63% in one run on October 8.

Two cautions apply. The test compares each model as served, not at equal settings: no thinking setting or output limit was sent for either model, so Managed Agents chose thinking behavior per model. Pass rates also depend on the grader, Claude Sonnet 4.6, which had to mark every line of a task's checklist as met.